`GET /v1/organizations/external_storage` is the Admin API request that lists all of your Amazon S3 customer-owned storage buckets, the buckets you supply for Enterprise Frontier Safeguards (beta). The newest come first, 20 to a page. Passing `?limit=` allows up to 1,000 per page. For the next page, send the response's `next_page` value as `?page=`.

```
GET /v1/organizations/external_storage?limit=1000
```